**Two ways to review rules, and how signing differs**

The code-modernization plugin for Claude Code lets a person record verdicts on extracted business rules in two ways. One needs the plugin's live pane, an early-access feature; the other does not.

| | Review deck | Review command |
|---|---|---|
| Invocation | `/modernize-review-pane [flagged\|p0\|all] [filter]` | `/code-modernization:modernize-review <system> [flagged\|p0\|all]` |
| Meant for | People with the pane | People without the pane |
| Presentation | Rule cards in the band above the prompt | The same questions, in pop-ups |
| Reviewer's note | Shown on the card and kept on a new verdict | Can keep the reviewer's own words as a `note` |

A deck card carries the rule and its citation, Given / When / Then, the suspected defect, the question for an SME, and, after a verdict exists, the verdict and note.

Both routes write the same pair of files: `analysis/<system>/RULE_REVIEWS.json` and the human-readable `RULE_REVIEWS.md`, whose columns are `Rule | Verdict | When | Title | Note`. The agent-written `BUSINESS_RULES.md` is never edited. Because the deck reads the file again before writing, a verdict the command recorded in the meantime is not lost.

Signing is a separate act on a different file. `/modernize-sign [name, role]`, or the pane's **sign the brief** button, opens a dialog that fills in the approval block of the brief: who approved, when, and whether the approval is for Phase 1 or the full plan. Nothing else in the brief is changed.